**Which Claude Code CLI sessions Claude is able to end**

Starting Claude Code with `--bare` loads only shell and file tools, so the session-ending tool is never registered there. Outside bare mode, that tool needs an interactive terminal session; running `claude` in an IDE's integrated terminal counts, and this is how the JetBrains plugin works. It also needs Claude Fable 5, Claude Sonnet 5, Claude Opus 4.8, or a later version in one of those families as the model, plus a supported provider (Microsoft Foundry, for example, isn't one). Only then does the CLI include `EndConversation`.